Stopping Claude from sending requests to an upload server that it can currently reach is one Python SDK call in the beta Claude Tag API (Claude Enterprise only). Pass the Bundle's `capp_` ID, the hosts under `match`, and the action:

```python
client = anthropic.Anthropic()

entry = client.beta.organization.claude_tag.bundles.domains.create(
    "capp_011CZkZjLP1cWxj5EtMmdgbq",
    match={"hosts": ["uploads.example.com"]},
    action={"type": "block"},
)
```

The result is a block domain entry; `action={"type": "allow"}` would produce an allow entry instead. Certain requests fall outside domain entries altogether, and a page opened with Claude's fetch tool is among them.